# A hotel group whose internal addresses keep moving

At a hotel group, internal servers are often relocated and old addresses forward to new ones. A Rust concierge service must trade a client ID and secret for a token to reach Claude through the company gateway, and the secret should not follow a forward.

The Anthropic Rust SDK (in beta) pairs with the `oauth2` crate here, added with `cargo add anyhow oauth2`. The token request goes through an HTTP client whose redirect policy is `none()`, so the client secret is not sent on to another address:

```rust
use oauth2::{
    ClientId, ClientSecret, TokenResponse, TokenUrl,
    basic::BasicClient,
    reqwest::{self, redirect},
};

let token_url = TokenUrl::new("https://auth.example.com/oauth/token".into())?;
let oauth = BasicClient::new(ClientId::new("my-client-id".into()))
    .set_client_secret(ClientSecret::new("my-client-secret".into()))
    .set_token_uri(token_url);
let http = reqwest::Client::builder()
    .redirect(redirect::Policy::none())
    .build()?;
```

Inside the async function given to the client builder's `credentials()`, the service calls `oauth.exchange_client_credentials()` and then `request.request_async(&http).await?`.